**Q: I want to add a small capability negotiation field to MCP. It's backward compatible, so a normal PR is fine, right?**

No. A new capability negotiation field is a new protocol feature, and in the Model Context Protocol (MCP) project that requires a Specification Enhancement Proposal (SEP), the project's design document, even when nothing breaks. Write a SEP for any of these:

- A protocol feature or method that is new, changed or removed, such as a new RPC method like `tools/execute` or a transport change
- Any change that is not backward compatible
- A change to message formats or schema structure
- An interoperability convention supported outside the core specification
- A governance or process change
- Anything controversial or with several plausible designs, for example changing how authorization works